Claude Code still offers Claude Haiku 4.5. On October 29, 2026, Anthropic removed that model from the model selector in chat, Claude Cowork, and Claude Design on the Free, Pro, and Max plans, but the change didn't affect Haiku 4.5 in Claude Code, where the model remained available.